A developer at a meal-planning startup is about to rewrite the system prompt of a Claude-powered recipe assistant and wants to know whether the rewrite helps. She has never tested the assistant systematically, and she is stuck on whether she needs a dozen test requests or a thousand.

What she needs is an eval: a set of input examples, a way to run the app on each one, and a way to grade each output. The `/claude-api build-eval` workflow recommends somewhere between fifteen and a hundred inputs for a first eval of a Claude application. That range is large enough that one odd case doesn't dominate the score and small enough that a person will read every input. She might start with forty recipe requests. The first size is not permanent, because the set can always be grown later.